To find who the client and counterparty are, the matter type, the key facts or any overrides for a matter in Anthropic's claude-for-legal product-legal plugin, open `matter.md`. A dated record of events, decisions, drafts and reviews is in `history.md`, free-form working notes go in `notes.md`, and skill outputs can be kept in an optional `outputs/` subfolder. These items sit together in a folder named for the matter's slug, and every such folder lives under `~/.claude/plugins/config/claude-for-legal/product-legal/matters/`, the storage location used by the `matter-workspace` skill.